Two graduate students who share an apartment both order food through Claude using the same plugin. One of them gets an interactive panel for ordering that appears inside the chat. The other, using a different client, has not seen it and asks whether she should expect it too.

The plugin is Order by Cash App, which brings local food ordering into Claude, and its marketplace listing puts a condition on this feature: "On clients that support it, an interactive ordering view opens right in chat." A client here is the application through which a person talks with Claude. The interactive ordering view is therefore not promised everywhere. It opens directly in the conversation when the client supports it, so whether the second student sees the view depends on whether the client she is using has that support.